**Last week one of our admins lifted a block on a connector so that staff could request it again. I searched the Activity Feed for an "unblocked" event and found nothing. Was it logged?**

Look for it under a different label. Removing a connector request block on its own records an `admin_connector_request_resolved` activity with `decision` set to `approved` and `resolved_count` set to `0`. `resolved_count` is the number of waiting members that the decision answered. The activity carries nothing that says a block was set or removed, so searching for block wording finds no match. Filter on `approved` together with a count of `0` instead. Blocks belong to the Admin API's Connectors API, which is in beta for Claude Enterprise organizations and unavailable to organizations with HIPAA readiness enabled.